Choosing between millions and billions affects everything in a comparable company spreadsheet, so units are settled before any building starts. Three other preparations come at the same stage: knowing where each number comes from, picking a period (quarterly data reveals trends, while last-twelve-months or LTM data smooths seasonality), and selecting peers that are truly comparable in business model, scale and geography. These four items make up the "Before You Start" checklist of the comps-analysis skill, which Anthropic publishes in the market-researcher plugin of its financial-services repository on GitHub.